Claude for iOS is uninstalled from the device's home screen. The user holds down on the app until the menu options appear, selects "Remove App", and then chooses "Delete App" from the next set of options. Uninstalling the app does not automatically cancel an active paid Claude subscription.